`result.type` and `error.type` are the two values a client checks on a `workflow_run.status_ended` event in Claude Managed Agents (beta), the event that closes a workflow run (an execution of an agent-written program that runs many agents). Either one can hold a value your code doesn't know. For `result.type`, whose known values are `completed`, `stopped` and `error`, an unrecognized value means the run ended some other way. For `error.type`, the type inside an error result, an unrecognized value should still be handled as an error.